Priya runs month-end reporting for a furniture wholesaler, and each small request she makes to Claude in her budget workbook seems to take ages. A colleague's slimmer workbook on the same laptop feels quick by comparison.

The weight of the file is the likely cause. Claude for M365 does its work inside the Office app: it sends a step to Office and waits for Office to finish. Two things shorten the time Office needs per step. One is a smaller used range, the area that reaches to the last cell of each sheet, which Ctrl+End reveals. The other is lighter formulas. Priya can trim stray formatting on empty cells, which moves that last cell outward, and ask Claude for formulas that calculate fast. With less for Excel to process, Claude for M365 gets its answers back sooner.